**Counting unique Claude Science sessions through the API**

To learn how many different Claude Science sessions a member had, an Enterprise organization can call the Claude Enterprise Admin API, which is limited to Enterprise plans:

```
GET /v1/organizations/analytics/users
```

The number isn't always present. On an aggregated row where no distinct count can be computed, the API returns null in its place. The field carrying this value is `distinct_session_count`, inside the `science_metrics` object.